**Q: I paste emails into the chat by hand. What happens when one of them is a bill that originally had a PDF attached?**

In pasted mode, where the owner supplies the email as pasted text, the inbox-manager skill in Anthropic's Small Business plugin tells Claude to do two things. It hands the receiving skill the full pasted text exactly as the owner gave it, and it says plainly that the attachment is not there. For a bill going to `ap-processor`, the skill that extracts line items from vendor bills, the skill's example message reads:

```
Ferguson bill → ap-processor. I only have the pasted text, not the PDF, so
the line items will have to come from what's below or from the file itself.
```